**What to gather before connecting Claude in Office to AWS Bedrock**

An admin who wants the Claude Office add-in to reach AWS Bedrock directly needs details from both AWS and Azure. On the AWS side, that means the account ID, a region where Claude models are accessible (`us-east-1` is the usual one), and the `aws` command-line tool pointed at that account. From Azure, it means the tenant ID, which the Entra admin center shows and which `az account show --query tenantId` prints. These are the three items checked by the Bedrock path of `/claude-for-msft-365-install:setup`, the wizard in Anthropic's claude-for-msft-365-install plugin.